**Ask Analytics: Rystad Energy Research Inside Claude**

Ask Analytics is a connector listed on the Claude marketplace. It links Claude to the analytics library of Rystad Energy, which lets Claude search that library and bring Rystad's latest research, insights and data commentary into a conversation.

Four kinds of material make up the library: research reports, market insights, data commentary and forecasts. These span five subject areas, namely oil and gas, power and renewables, supply chain, energy transition and macro. A person studying hydrocarbon markets and a person following renewable power are therefore drawing on the same collection through the same connector.

The interaction begins with an ordinary question written in plain language. Claude then looks for the Rystad documents most relevant to that question and presents them with dates and references. The marketplace listing gives the purpose of this design in its own words: it is so that "answers are grounded in Rystad analysis rather than general web content." The dates tell a reader when a piece of analysis was produced, and the references point back to the Rystad documents behind an answer.

Information moves in one direction only. Ask Analytics is read-only, meaning that it retrieves material from Rystad Energy and never modifies data in the user's Rystad account.